**Creating, fetching, listing and deleting skills from TypeScript (beta)**

Four operations cover skills in the beta namespace of the Anthropic TypeScript SDK, and updating a skill is not among them. Making a skill or fetching one by ID produces a `BetaSkill`, listing produces a `BetaSkillsPageCursor`, and removing one produces a `BetaDeletedSkill`. The requests go to /v1/skills or /v1/skills/{skill_id}. The matching methods are `create`, `retrieve`, `list` and `delete` on `client.beta.skills`, shown with the SDK client as `client` and request parameters as `params`.

```ts
client.beta.skills.create({ ...params });            // POST /v1/skills
client.beta.skills.retrieve(skillID, { ...params }); // GET /v1/skills/{skill_id}
client.beta.skills.list({ ...params });              // GET /v1/skills
client.beta.skills.delete(skillID, { ...params });   // DELETE /v1/skills/{skill_id}
```